**Q: Tool-result clearing helps, but the giant outputs still land in my Claude agent's context before they get removed. Is there a way to keep them out in the first place?**

Yes, look at programmatic tool calling (PTC). With PTC, tools run inside a program that the model writes, which prevents large results from entering the context at all.

PTC and tool-result clearing take different approaches to tool bloat. Clearing acts afterward: results enter the context window, pile up, and the old, re-fetchable ones are later dropped while the record of each call remains. PTC keeps the large results out of the window entirely. If your concern is the moment when those giant outputs arrive, PTC is the feature aimed at that point.